The maintainer of a gardening-advice chat plugin in PHP is rewriting it as a Ruby app and translates the code line by line. The chat avoids re-uploading its history to the Claude API on each turn, and the call that submits a turn does not carry over by name.

Both SDKs have the helper for message threads, the beta Messages API feature in which the server keeps the conversation for a short time. It ships in PHP 1.2.0 and Ruby 2.2.0 or later. Creation looks alike, but PHP submits a turn with `send` and Ruby with `send_message`:

```php
$thread = $client->beta->messages->thread(...);
$thread->send([...]);
```

```ruby
thread = client.beta.messages.thread(...)
thread.send_message({...})
```

Behavior is the same in both languages: the helper adds the beta header, creates the thread on the first turn and keeps the full conversation in memory for replays.